**I keep seeing "visual token" in discussions of Claude's vision feature. What is one, in plain terms?**

It is a square patch of the picture, 28 pixels wide and 28 pixels tall. Claude processes an image as a grid of these patches, so the count is patches across times patches down: `⌈width / 28⌉ × ⌈height / 28⌉`. The brackets mean that each division rounds up, so a partial patch at the edge counts as a whole one.

| Image | Grid | Visual tokens |
| --- | --- | --- |
| 200x200 px | 8 × 8 | 64 |
| 1000x1000 px | 36 × 36 | 1,296 |
| 1092x1092 px | 39 × 39 | 1,521 |

All three fit both of Claude's resolution tiers, standard and high-resolution, without resizing. Larger images may be downscaled first, which changes the count.